The checkbox "This gateway checks that each token's subject belongs to your organization" appears in the Claude Tag **Connect a gateway** dialog. It should be selected only if the gateway rejects every subject outside the organization, a subject being the identifier of one agent in a Claude Tag token. The Claude Tag gateway sample (anthropics/claude-tag-wif-gateway-sample) meets this condition through its `principals` and `organization_principals` mappings. Its optional `channel_principals` mapping should stay commented out, as the example config ships it, because that mapping accepts a matching channel ID from any organization.